# Design note: a transcript viewer built on the TypeScript Agent SDK

The viewer shows three things from a session: Claude's reasoning, MCP (Model Context Protocol) tool output, and files that tools return by reference.

**Reasoning panel.** Thinking is set with a `ThinkingConfig`, which takes precedence over the deprecated `maxThinkingTokens`. The viewer uses the adaptive form, available on Opus 4.6 and later, in which the model determines when and how much to reason.

```typescript
const thinking: ThinkingConfig = { type: "adaptive", display: "summarized" };
```

The `display` value is deliberate. On Claude Opus 4.7 and later the API default is `"omitted"`, so `"summarized"` is needed to get content in `thinking` blocks. On providers such as Amazon Bedrock and Google Cloud's Agent Platform, Claude Code doesn't pass `display` for earlier models that it recognizes (Opus 4.6, Sonnet 4.6, Haiku 4.5 and earlier). Those models follow their default whatever the viewer sets.

**Tool output panel.** An MCP tool's result has the `CallToolResult` shape from `@modelcontextprotocol/sdk/types.js`. Its `content` array holds `"text"`, `"image"`, `"audio"`, `"resource"` or `"resource_link"` blocks. The panel can't treat `structuredContent` as an alternative to `content`, because that JSON object can accompany it, image blocks included. The optional `isError` boolean drives the error styling.

**Files panel.** With Agent SDK v0.3.257 or later, Claude Code turns each `resource_link` block into an `SDKMcpResourceLink`. The panel reads `resourceLinks` on `SDKUserMessage.tool_use_result` and also `resource_links` on `SDKTaskNotificationMessage`, which covers calls that finished in the background.

Rows can rely on `uri` and `name`, since Claude Code drops any block where either isn't a string. Rows must tolerate a missing `title`, `description`, `mimeType`, `size` (bytes) or `annotations`, because these are optional and are also left out when their value has the wrong type.